Two things accompany every request that uses short-lived server-side conversation storage on `POST /v1/messages`, whether it opens the conversation or extends it. One is the `thread` field, of type `create` or `continue`. The other is the opt-in for this beta, called message threads. From cURL the opt-in travels as a header:

```
anthropic-beta: message-threads-2026-08-12
```

An Anthropic SDK takes it as a parameter of the regular `create` method; in Python, `client.beta.messages.create` receives `betas=["message-threads-2026-08-12"]` on create and continue calls alike.